A grant-writing assistant for biology labs answers reliably in its editor window, but the nightly job that summarizes new papers sometimes saves empty summaries. A citation-lookup tool that calls Claude internally does the same.

Only the editor's call has fallback, which sends a request to another model after a safety classifier declines it with `stop_reason` set to `refusal`. On Claude Platform, that setup doesn't extend to an app's other request paths. Retry handlers, background workers, subagents and model calls inside tools each need their own fallback.

The developer lists every place that calls Claude, including the nightly job and the lookup tool. Each gets one approach: server-side fallback (beta), client-side fallback in the SDK (beta), or custom retry code. A missed path is easy to overlook, since a refusal returns HTTP 200.